**Inheriting an organization nobody mapped**

Nadia has just taken over Claude administration at a retail chain and has been asked to tailor access by team. She doesn't know what is switched on today or who holds which role, and she is tempted to start building anyway.

Step 1 in setting up role-based permissions on a Claude Enterprise plan is an audit of current settings:

1. Open Organization settings > Capabilities and review which features are enabled or disabled at the organization level.
2. Go to Organization settings > Members to export or review the member list.
3. Note each member's current built-in role: User, Admin or Owner.

The capability review matters because a member gains access to a role-managed setting only when both the organization setting and the role setting are on.